**Can't delete the bucket's record? Ask before cutting access**

Not every organization can delete Anthropic's record of its Amazon S3 bucket, the External Storage. On Claude Platform on AWS, for instance, the delete isn't possible once a workspace has used the bucket. An organization in that position should go to its Anthropic account team ahead of removing Anthropic's access. In the normal path for Enterprise Frontier Safeguards (EFS, in beta), the bucket and the access are both kept until the record's delete completes. This rule covers a bucket detached from its last workspace, whose Admin API status is `draining`.